**ankra-backups**

The `ankra-backups` skill of the Ankra plugin for Claude protects stateful stacks into a backup vault and restores them from it. It works with this command:

```
ankra backup vaults
```

Vaults are the S3-compatible buckets that cluster backups and migration data move through. The Ankra plugin itself is listed in the Claude marketplace for building, shipping and operating Kubernetes with Ankra.